`~/.zoom/logs` is the log directory that the Zoom plugin's Session Join Pattern guide creates among its prerequisites for the Zoom Video SDK on Linux. The guide, which belongs to the partner-built Zoom plugin in Anthropic's knowledge-work-plugins repository, makes it the last prerequisite step, after the system dependencies and the headless Linux setup:

```bash
# Create log directory
mkdir -p ~/.zoom/logs
```